Following what an AI model changed in a spreadsheet requires some way to see where the edits landed. Anthropic's approach is to have Claude work in the cells themselves and outline every change, so the user can keep track of what was done. This behavior belongs to Claude Sheets, which Anthropic announced as available in beta on November 10, 2026.